A chief financial officer sitting in on an onboarding session wants one last look at everything before any exchange account is created in Tres Finance. Step EX-5 of the tres-wallets-upload skill, part of the TRES Finance plugin for Claude Code, provides that checkpoint. Claude is told to present a plain-text summary of all queued accounts, meaning those whose credentials were collected earlier and are waiting to be created. The skill's example looks like this:

```
Ready to connect the following exchange accounts to Tres Finance:

1. My Binance Account (BINANCE_EXCHANGE)
2. Kraken Main (KRAKEN)

Shall I proceed?
```

After showing the summary, Claude is instructed to wait for explicit user confirmation, such as "yes", "confirm" or "go ahead". Account creation belongs to the next step, EX-6, so the officer can read each name and exchange before that reply is given.